A customer of yours who qualifies for zero data retention (ZDR) under criteria that Anthropic approved in writing is marked without a list ID:

```json
{
  "policy_attestations": {
    "efs_edc_20261119": {"type": "policy"}
  }
}
```

One who qualifies by matching Anthropic's eligibility list gets `{"type": "list", "eligibility_list_id": "elst_..."}` under the same key, naming the version used for the match. Both forms leave the other `policy_attestations` keys as they were, and both go to the Claude API's `POST /v1/user_profiles/{id}` endpoint with the `platform-efs-attestation-2026-11-05` beta.